Connector permissions are the part of a Claude Enterprise custom role that controls which connectors, and which tools on those connectors, the role can use. Connectors are the apps and services connected to the organization, such as Slack, Google Drive, or Jira. Capabilities, by contrast, cover Claude's built-in features. Connector permissions are set on the Connectors tab of the role editor, which sits next to the Capabilities and Permissions tabs.